`ANTHROPIC_ORGANIZATION_ID` is one of three environment settings the Anthropic SDK needs before it attempts a Workload Identity Federation exchange when no profile is active. The others are `ANTHROPIC_FEDERATION_RULE_ID` and the identity token, given as either `ANTHROPIC_IDENTITY_TOKEN` or `ANTHROPIC_IDENTITY_TOKEN_FILE`. With any of the three unset and no active profile, the SDK reports missing credentials instead of exchanging. Set all three, or configure a profile.